An old inventory-sync script sends the warehouse key twice, once in a header and once in a JSON field. Its maintainer, now running it through Claude Managed Agents, switched off secret filling for the payload and expected that field to arrive empty. The warehouse vendor reports a strange string there instead.

That string is the placeholder. A vault's `environment_variable` credential appears in the sandbox as an opaque stand-in, and `injection_location` decides where the real secret replaces it on the way out:

```json
"injection_location": { "header": true, "body": false }
```

In a disabled location the placeholder is neither substituted nor stripped. The literal opaque string goes to the third party in that spot, here the JSON field. Nothing cleans it up in transit, so the maintainer should drop the redundant field from the script, or enable `body` if the vendor actually reads the key from there.